# How a Custom Tool Call Gets Answered in Claude Managed Agents

In Claude Managed Agents (beta, reached in the Python SDK through `client.beta`), a custom tool is one that your own code executes. When the agent wants to use it, the session emits an `agent.custom_tool_use` event. Three fields on that event drive the client's behavior: `name` identifies the tool, `input` carries the arguments, and `evaluated_permission` says how the call is to be treated. That last field takes one of three values: `allow`, `ask` or `deny`.

The simplest value is `allow`. The client executes the tool named in `event.name` with `event.input` and reports the output straight away. No confirmation event comes first.

Output travels back as an event of its own, sent with `client.beta.sessions.events.send`:

```python
client.beta.sessions.events.send(
    session_id=session.id,
    events=[
        {
            "type": "user.custom_tool_result",
            "custom_tool_use_id": "sevt_abc123",
            "content": [{"type": "text", "text": "All 42 tests passed."}],
        }
    ],
)
```

Two fields in this payload deserve attention. `custom_tool_use_id` links the result to the request: it holds the `id` of the `agent.custom_tool_use` event being answered, which in a loop is `event.id` and looks like `sevt_abc123`. `content` is a list of content blocks, so text output is wrapped as `{"type": "text", "text": ...}` inside a list.

The value `deny` calls for no action from the client. The tool stays unexecuted and no `user.custom_tool_result` goes out, because the server supplies the answer to that call. The remaining value, `ask`, means a decision to approve or refuse has to be made before the tool can run.